"Let cloud sessions run commands here in auto mode" is the setting in the Claude desktop app that lets Claude Code cloud sessions use local tools, meaning they can work with files and run commands on that computer. The user turns it on and then confirms. Anthropic's November 30, 2026 changelog entry notes a prerequisite: "Let your phone and claude.ai start sessions here" must already be on.